**The 15,000-token threshold for subagent descriptions in Claude Code**

Claude Code estimates how many tokens your non-built-in subagents take up, counting for each one its name and the `description` field in its frontmatter. Once the combined estimate passes 15,000 tokens, a warning is shown, yet all of the agents continue to load. The full warning includes the estimate, for example `(~16.2k tokens)`, and begins `Agent descriptions are over the 15.0k-token limit`. In its shortened version it says `agent descriptions are too long`.